Switching every AI Companion feature on or off is a global operation in the Zoom Meeting SDK for Windows, so it lives on the main controller and not on the Smart Summary or Query helpers. The Zoom plugin, a partner-built Claude plugin in Anthropic's knowledge-work-plugins repository, reaches these global controls by calling `meetingService->GetMeetingAICompanionController()`. The pointer that comes back is an `IMeetingAICompanionController*`, which the plugin's code names `aiCtrl`.

```cpp
IMeetingAICompanionController* aiCtrl = meetingService->GetMeetingAICompanionController();
if (!aiCtrl) return;
```